A customer support lead at an outdoor clothing retailer keeps seeing the same split. Findings about shoppers' trouble on the website sit in one place, while the tools that the marketing, support and sales teams use to respond sit elsewhere. He asks whether Claude can reach both sides.

The Noibu plugin in the Claude plugin marketplace covers both. On one side, it connects Claude to a store's session, error and conversion data through Noibu. On the other, it connects Claude to marketing, support and commerce platforms. The plugin's listing describes these as the platforms "that put insight into motion," and says that making both connections "bridges the gap between customer experience and revenue." For the support lead, this means that his own category of tool, support platforms, is among those the plugin links to Claude, alongside marketing and commerce platforms.